**Starting a Managed Agents session with an uploaded file mounted**

To give an agent an uploaded CSV from the start of a Claude Managed Agents session, pair the upload's ID with a mount path such as `/data.csv`. In the Go SDK's beta types, that pair forms an `anthropic.BetaManagedAgentsFileResourceParams`. Wrap it as `OfFile` and list it under `Resources` in the parameters for `client.Beta.Sessions.New`, which also identify an existing agent and environment.

```go
csv := anthropic.BetaSessionNewParamsResourceUnion{
    OfFile: &anthropic.BetaManagedAgentsFileResourceParams{
        FileID:    file.ID, // from client.Beta.Files.Upload
        MountPath: anthropic.String("/data.csv"),
    },
}
session, err := client.Beta.Sessions.New(ctx, anthropic.BetaSessionNewParams{
    Agent:         anthropic.BetaSessionNewParamsAgentUnion{OfString: anthropic.String(agent.ID)},
    EnvironmentID: environment.ID,
    Resources:     []anthropic.BetaSessionNewParamsResourceUnion{csv},
})
if err != nil {
    panic(err)
}
```